**Explain this to me: after `ant auth login`, our SDK app authenticates fine, but a bash helper that uses `$ANTHROPIC_API_KEY` in its `curl` calls gets an empty value.**

Those are two separate ways to authenticate. `ant auth login`, in Anthropic's `ant` CLI, saves an OAuth profile on disk. Later `ant` commands and Claude API SDK clients find that profile automatically, which is why a bare `Anthropic()` client with no arguments works. A script that reads `ANTHROPIC_API_KEY` directly gets nothing from the login.

To run the helper as written, use the API-key method and set `ANTHROPIC_API_KEY` in its environment. Be careful about exporting it shell-wide, because an exported key overrides your profile (from `ant` 2.17.0, all but one passed with `--profile`). Rewriting the helper to call `ant` lets it use the login.